Minutes before a review, a product manager notices that the bar chart Claude added to slide 4 still shows last week's numbers. An older chart linked to a spreadsheet is stale too.

In Google Slides, charts created by Claude for Google Workspace (beta) are inserted as images, not as linked Sheets charts, so they do not update when numbers change. He should ask Claude to regenerate the bar chart with the new figures. The older chart needs a different fix: Claude cannot refresh an existing linked chart, so he clicks "Update" on it himself after changing the source sheet. If he also asks for a picture from a web address, Claude needs his approval each time it inserts one.